A Kolena Agent, the codified document review built with the Kolena connector for Claude, can be followed up with questions once it exists. Kolena's listing in the Claude marketplace gives the example "which invoices weren't approved last week, and why". It says the user gets the answer that the workflow exists to produce, such as the exceptions to chase, the renewal dates or the figures that feed the user's model. Each of these, the listing adds, is traced to the page it came from.